# Decision Guide: Which /design-system Mode to Run

Anthropic's knowledge-work-plugins GitHub repository includes a Design plugin, and that plugin's design-system skill audits, documents or extends a team's design system. The skill takes one of three modes, as its argument hint shows: "[audit | document | extend] <component or system>".

```
/design-system audit                    # Full system audit
/design-system document [component]     # Document a component
/design-system extend [pattern]         # Design a new component or pattern
```

**Do you suspect inconsistent names or hardcoded values across components?** Run `audit`, the full system check. The report template opens with a summary of components reviewed, issues found and a score out of 100. A naming consistency table follows, recommending a standard to adopt for each issue. After it come a table of token coverage (tokens being the atomic values, such as colors and spacing, that define the visual language) and a table of component completeness. The report closes with three priority actions, the most impactful improvement first.

**Does a component lack written guidance?** Run `document` with its name to cover its variants, states and accessibility notes. One of the skill's tips is to document as you build, on the grounds that a component is easier to document while it is being designed.

**Is something missing from the system?** Run `extend` to design a new component or pattern that fits what already exists.

**Are you unsure where to begin?** The skill's first tip is to start with an audit: "Know where you are before deciding where to go."

**Is the documentation backlog large?** The third tip ranks coverage above perfection and puts it in numbers: "80% of components documented beats 100% of 10 components."